**`{"type": "auto"}` in the Python, TypeScript and Ruby SDKs**

`{"type": "auto"}` selects the Claude Managed Agents permission policy under which the server evaluates each tool call. In the Python, TypeScript and Ruby SDKs you pass that same JSON shape as an untyped dict, object literal or hash. A toolset entry in Python looks like this:

```python
{
    "type": "agent_toolset_20260401",
    "default_config": {"permission_policy": {"type": "auto"}},
}
```

Python and TypeScript only type-check the value from the release that adds it. The wire API accepts it regardless.